**Removed the old ID key and forgot the new one**

During a move from chart 1.x, an engineer deletes `api.wif.tunnelId` from `values.yaml` but never writes the `tnl_...` value anywhere else. The MCP tunnel, a research preview feature of Claude Platform deployed here by Helm, is not at risk: on re-run, the setup component takes the ID already saved in the `mcp-tunnel` Secret. What suffers is the accuracy of the values file, and the fix is to record the ID explicitly under `tunnel.id`.